**Linked billing: the two views of customer usage**

Linked billing, a beta feature from Anthropic, lets a platform's customers link their own Claude Console organization to the platform's app so that Anthropic bills them directly for Claude usage. A platform that offers it has two ways to monitor what each linked customer uses. The first is the User profiles page in the Claude Console. The second is the Usage and Cost Analytics API, also in beta, with results grouped by `user_profile_id`. A user profile is the record that the platform creates for each customer organization that will pay.